**Q: Our board wants proof, not my summary. Where can a nonprofit admin get checkable answers about what Claude does with our data?**

Anthropic's on-demand webinar "Claude for Nonprofits: An Admin's Guide to Data Handling and AI Policy" addresses this. It provides answers in writing on how Claude handles a nonprofit's data on both Team and Enterprise. Those answers come with links to public pages, so the organization's ED, board or counsel can check them directly instead of relying on the admin's word. The webinar is intended for the admin in charge of the nonprofit's Claude settings.